A server that never comes up and skill requests that get refused can share one cause in self-hosted Claude Managed Agents: a rollback to a release that predates workload authorization grants (beta). Startup fails there if the configuration sets `agent_identity.wag`. Environment and skill requests are refused if they carry the second beta in a header like this one:

```
anthropic-beta: managed-agents-2026-04-01,self-hosted-2026-12-01
```

Have clients drop `self-hosted-2026-12-01`. The releases that behave this way are 0.17 and every earlier one.